Billing spikes or denial-of-service conditions can follow when an AI agent is made to call expensive APIs again and again. This repeated calling, termed loop amplification, takes advantage of the fact that agent operations are automated. In the chapter on current threats to agentic systems, Anthropic's "Zero Trust for AI Agents" guide classes it as a resource exhaustion attack.